**No policy written, so which one applies?**

A custom tool defined in Claude Managed Agents with just a type, name, description and input schema still has a permission setting: it falls under `always_allow`. To pick `always_ask` or `auto` instead, or to state `always_allow` outright, add one more key to that tool's definition, on the same level as `input_schema`. The key is `permission_policy`, and its value is an object with a `type`:

```json
"permission_policy": { "type": "always_allow" }
```